**Timing of `vimInsertModeRemaps` sequences in Claude Code**

`vimInsertModeRemaps`, the Claude Code setting that maps a two-key INSERT-mode sequence such as `jj` to Escape in vim editor mode, uses a one-second window. The first character is inserted normally. If the second arrives within one second, Claude Code removes the pending character and switches to NORMAL mode, so neither character remains in your input. Once the window has passed, or when a different key follows, both characters stay as literal text.